**Keeping visit timing consistent between diagram and schedule**

If a trial's visit-by-visit schedule places Visit 1 at Day 0 and Visit 2 at Day 30 ± 7, the overview diagram of the study should show corresponding time points. This match is called for by the NIH/FDA clinical trial protocol template, where the diagram is Section 1.2 Schema and the schedule is Section 1.3 Schedule of Activities. The template appears as `FDA-Clinical-Protocol-Template.md` in Anthropic's anthropics/healthcare repository, within the clinical-trial-protocol skill.